**We never set `effort` on Claude Opus 5.5. Is leaving it out safe on Claude Fable 5.2?**

The request succeeds, but it runs differently. The `effort` parameter controls how deeply the model thinks, and the two models have different defaults: `medium` on Claude Opus 5.5 and `high` on Claude Fable 5.2. A migrated request that omits `effort` therefore runs one level higher. You get no error, and the shift appears only as different cost, latency, and results.

Set `effort` explicitly in the requests you move to `claude-fable-5-2`. Then re-run your effort sweep, meaning a comparison of effort levels on your own evals, and re-baseline cost and latency instead of reusing your Claude Opus 5.5 numbers.